Output from a terminal can be included in a message to Claude when you use the Claude Code extension in VS Code. You identify the terminal by its title, swapping each space for an underscore, so a title such as "test run" becomes `test_run`. In the prompt box, that title goes directly after the prefix `@terminal:`, giving `@terminal:test_run`.